**The Claude Enterprise Model Router: What It Is and Why It Exists**

On December 14, 2026, Anthropic released a model router in beta for Claude Enterprise. The router operates in the unified Claude experience, which brings chat and Cowork together, and it appears in the model picker under the name "Auto." With Auto selected, Claude reads the first message of each new chat and chooses two things: the model and the effort level. The candidate models are Claude Haiku 5.5, Sonnet 5.5, and Opus 5.5.

Anthropic explained the feature as an answer to a selection problem. People bring Claude work that ranges from fixing grammar to building a strategic plan, and the right model for a given job isn't always clear. Some organizations manage cost by setting one default model for all users or by limiting access to frontier models, but those measures can also keep an employee from a more capable model when the work calls for one. The router is designed so that complex work gets a more capable model, simple work uses no more than it needs, and team members don't have to choose a model for every chat.

At launch, Auto divided work into three tiers. Short, simple tasks, such as summarizing an email thread, extracting data, or fixing grammar, went to Haiku 5.5. Everyday work went to Sonnet 5.5; Anthropic's examples were drafting documents, updating records across connected apps, and completing finance and accounting tasks. Opus 5.5 received multi-step or high-stakes work, such as data analysis, and strategy and planning. Anthropic cautioned that this matching may change over time, including as new models become available.